# Choosing an attribute condition for a Claude Tag Google Cloud pool

The attribute condition on your workload identity provider decides which Claude Tag agents may authenticate to Google Cloud. An agent is Claude's identity in one Slack channel, and the token's subject names it.

**List exact subjects for the strongest check.** One agent is written as follows, and several agents are one such comparison each, joined with CEL's or operator.

```text
assertion.sub == "<full subject>"
```

This form takes upkeep, because it refuses each new agent until you add its subject. A new channel gets its own agent, except in cases such as a public channel shared across workspaces in your Enterprise Grid. So does each group DM and each direct message from a member without a Claude account.

**Use the prefix to admit every agent in your organization.** This form is the minimum.

```text
assertion.sub.startsWith("wimse://identity.anthropic.com/org/<your organization ID>/agent/")
```

It still lets you narrow access by granting IAM roles only to individual agents' `principal://` members. Under either form, IAM grants and VPC Service Controls rules that name individual agents need each new agent added.

**Map the tenant claim to grant roles to all agents together.** The optional mapping `attribute.org` = `assertion.tenant` makes your organization's agents one principal set. Since `tenant` carries the same organization ID as the subject, `attribute.org == "<your organization ID>"` is the prefix check written against a claim.

An exact subject doesn't always mean a single channel. Once a public channel is shared inside your Enterprise Grid, other sessions can use its agent ID, such as sessions in other public channels shared the same way. A rule pinned to that subject accepts tokens from all of them.